**Q: I added hosts to `mcp.allowed_hostnames` in the settings file and restarted, but my self-hosted Claude Managed Agents server doesn't log my new list. What could override it?**

Check the environment for `CMA_MCP__ALLOWED_HOSTNAMES`. When that variable is set, it overrides the allowed hostnames in the settings file. An empty value counts as set, so a blank definition still wins over the file. If it's present, change the variable as well when you allow hosts for workload authorization grants, the beta feature that gets each agent an OAuth access token. Then restart again and confirm that each server logs your `mcp.allowed_hostnames` list.